**Archived server sessions after a Remote Control reconnect**

Reconnecting with `/remote-control` after a Remote Control connection failure can archive the server session that Claude Code was using. Remote Control is the feature that links a local Claude Code session to claude.ai/code and the Claude app. The archiving happens in two cases: compaction rewrote the conversation in the meantime, or you switched conversations with `/resume` in the meantime. The session isn't lost, and you can still find it among your archived sessions at claude.ai/code.